`sendMessage` and `sendFile` in the example `ChatManager` class, from the Zoom plugin's Zoom Video SDK for Web chat guide, check conditions before sending. `sendMessage` throws "Chat is disabled" when the privilege is `ChatPrivilege.NoOne`; otherwise it calls `send` if a receiver ID is given and `sendToAll` if not. `sendFile` throws when file transfer is disabled or when `file.size` exceeds `maxFileSize`, in bytes.

```javascript
if (privilege === ChatPrivilege.NoOne) {
  throw new Error('Chat is disabled');
}
if (receiverId) {
  await this.chatClient.send(text, receiverId);
} else {
  await this.chatClient.sendToAll(text);
}
```